**Mandatory tool calls still need instructions**

Deshawn set up a customer texting bot for a phone-accessory kiosk and required a tool call on every message. He worries that the bot could run account lookups before anyone has said who they are.

In the Claude API, `tool_choice={"type": "any"}` requires a tool call and leaves the selection to Claude, so the system prompt guides that selection. The SMS chatbot in the Claude Cookbook notebook "Tool choice" (published May 15, 2024) pairs the setting with this prompt in Python:

```python
system_prompt = """
All your communication with a user is done via text message.
Only call tools when you have enough information to accurately call them.
Do not call the get_customer_info tool until a user has provided you with their username. This is important.
If you do not know a user's username, simply ask a user for their username.
"""
```

Here `get_customer_info` is the account lookup tool. The chatbot uses `claude-haiku-5-5`, since Claude Opus 5.5, Claude Sonnet 5.5, and Claude Fable 5.1 answer forced `tool_choice` with a 400.